An inline plugin entry is a plugin entry written in a Claude Code settings file. When it sets `headersHelper`, a command that prints the HTTP headers for the archive download, Claude Code requires the same folder trust or settings approval as for a marketplace-level command in that file. In a project's `.claude/settings.json`, that means accepting the workspace trust dialog for the folder itself. Each install or update also follows the usual acceptance rules for a plugin entry's command, such as the prompt from `claude plugin install` showing the command and archive URL.